# Code review: a bounded analyzer in the TypeScript Claude Agent SDK

The goal of this change is a read-only `code-analyzer` subagent (a separate agent instance the main agent delegates to), with no nested spawning, at most five subagents at a time, and a stop at an estimated $5. These limits assume TypeScript SDK v0.3.219 or later, which bundles Claude Code v2.1.219 or later. Submitted code:

```typescript
import { query } from "@anthropic-ai/claude-agent-sdk";

try {
  for await (const message of query({
    prompt: "Analyze the architecture of this codebase",
    options: {
      allowedTools: ["Read", "Grep", "Glob", "Agent"],
      agents: {
        "code-analyzer": {
          description: "Static code analysis and architecture review",
          prompt: "You are a code architecture analyst.",
          tools: ["Read", "Grep", "Glob"]
        }
      },
      env: {
        CLAUDE_CODE_MAX_SUBAGENT_SPAWN_DEPTH: "1",
        CLAUDE_CODE_MAX_CONCURRENT_SUBAGENTS: "5",
      },
      maxBudgetUsd: 5,
    },
  })) {
    if ("result" in message) console.log(message.result);
  }
} catch (error) {
  console.error(`Session ended with an error: ${error}`);
}
```

**Blocking: `env` drops `PATH`.** In TypeScript, the `env` option replaces the subprocess environment, so this object discards variables like `PATH`. Spread `process.env` first:

```typescript
env: {
  ...process.env,
  CLAUDE_CODE_MAX_SUBAGENT_SPAWN_DEPTH: "1",
  CLAUDE_CODE_MAX_CONCURRENT_SUBAGENTS: "5",
},
maxBudgetUsd: 5,
```

The Python SDK (v0.2.127 or later for these limits) merges `env` into the inherited environment, so its equivalent needs no spread: `env={"CLAUDE_CODE_MAX_SUBAGENT_SPAWN_DEPTH": "1", "CLAUDE_CODE_MAX_CONCURRENT_SUBAGENTS": "5"}, max_budget_usd=5.0`.

**Approved: the agent definition.** The shape is correct. `allowedTools` includes `Agent`, the tool through which Claude invokes subagents, and the `code-analyzer` entry under `agents` has a `description`, a `prompt`, and a `tools` list without Edit, Write, or Bash.

**Note for later changes.** A subagent that lists tools gets those tools, but turning on `memory` also grants Read, Write, and Edit. If someone enables `memory` on `code-analyzer`, the three-item list will no longer keep it from editing files.